**Starting from code instead of typing the AWS gateway steps by hand**

Teams that want to provision Claude apps gateway on Amazon ECS with AWS Fargate can begin from ready-made files. A script named `setup.sh` runs the Fargate provisioning steps, `terraform/` covers the same scope declaratively, and a `Dockerfile` and `gateway.yaml.example` handle the image and its configuration. These files illustrate a customer-managed setup and are not a supported production deployment, so they call for review and adaptation first. They live in the `anthropics/claude-code` repository on GitHub under `examples/gateway/aws`.